A new hire at a ski resort inherits the snow-report agent, whose tools run in the resort's own container. She wipes that container, starts a new session, and is surprised to find the agent's skills and its notes about each slope present again.

The environment is a `self_hosted` one in Claude Managed Agents, and in that setup Anthropic still receives or holds three kinds of data:

- **Tool inputs and outputs** flow to Anthropic's control plane so the model can see results.
- **The agent's skills** are stored by Anthropic.
- **The contents of attached memory stores**, such as the slope notes, are stored by Anthropic too.

Skills and memory contents are copied into the sandbox for the session, which explains their return. Changes the agent makes to memory sync back to Anthropic. The sandbox's filesystem contents and its network egress otherwise remain in the resort's environment.